`toolRunner.streaming()`, the streaming mode of the Claude Java SDK tool runner, treats two kinds of flawed tool call differently. A call that `max_tokens` cut off is skipped. A call whose input is invalid JSON is run anyway. Since the second kind does reach the tool, the input check belongs inside the tool's own code.

```java
toolRunner.streaming() // skips calls cut off by max_tokens; runs calls with invalid JSON
```